# "Shrink your file" on a two-page menu card

A wedding venue's planners are baffled: a small seating document was refused with advice to make it smaller. The advice came from the venue's AI security server, which answers Inference hooks file frames for its Claude Enterprise organization (file checks are in beta). The frame carried this:

```json
{"type": "unreadable", "reason": "too_large"}
```

The developer read that `sensitivity_labels` value as a size complaint. It means that the file's label data, or the structure that holds it, takes more than Anthropic's label read allows. It has nothing to do with the organization's file size limit, and Anthropic can refuse a file over that limit without sending a frame at all.

Change the `deny_reason` to say that the Microsoft Purview label couldn't be read, keeping in mind that on a file frame this text might not reach the member.